**Q: With Zoom's in-client authorization, I should register the event listener before I trigger the popup, right?**

Right. The In-Client OAuth example in the partner-built Zoom plugin, part of Anthropic's knowledge-work-plugins repository, says so in a comment: "Set up authorization listener BEFORE calling authorize". The `onAuthorized` listener reads `code` and `state` from the event and posts them as JSON to the backend token endpoint:

```javascript
zoomSdk.addEventListener('onAuthorized', async (event) => {
  const { code, state } = event;

  const response = await fetch('/api/auth/token', {
    method: 'POST',
    headers: { 'Content-Type': 'application/json' },
    body: JSON.stringify({ code, state })
  });
});
```

Only after this listener is in place does the frontend fetch the challenge and call `zoomSdk.authorize()`. The example's full listener also shows the app when the response is OK and an 'Authorization failed' error otherwise.